A credit analyst reviewing a manufacturer wants to follow each year's sales all the way down to the bottom line, seeing which costs absorb the money along the way.

In a workbook built with the datapack-builder skill, from the Investment Banking plugin in Anthropic's financial-services GitHub repository, that view is Tab 2, Historical Financials (Income Statement). Its purpose is the complete profit and loss history. The skill tells Claude to include:

- revenue broken down by segment or product line
- cost of goods sold or cost of revenue
- gross profit and gross margin %
- detailed operating expenses: S&M (sales and marketing), R&D (research and development) and G&A (general and administrative)
- EBITDA (earnings before interest, taxes, depreciation and amortization) and Adjusted EBITDA
- below-the-line items: D&A (depreciation and amortization), interest and taxes
- net income

The analyst can read down one column to trace a single year from revenue to net income.